`/readyz` is the readiness endpoint of Claude Code's self-hosted Agent Proxy. Query it on the proxy's machine as the proxy's account:

```bash
curl http://127.0.0.1:8081/readyz
```

It answers 200 once Anthropic has accepted a heartbeat from the proxy. The answer can lag behind a failure: the endpoint can keep returning 200 for up to 90 seconds after heartbeats start to fail.